Losing a feature unexpectedly is avoidable for a Claude Enterprise organization that plans to use its own AWS KMS key. Some features are turned off or work differently under that arrangement, which is called customer-managed encryption keys (CMEK). The organization should learn which ones are affected first, and only then proceed with the CMEK setup on AWS KMS.